The TLS handshake between Anthropic and the proxy is the second point of failure to check when a request through a Claude Enterprise MCP tunnel fails, after the tunnel client's connection to Anthropic. A failure here leaves one of two messages in the proxy's log: `tls handshake failed` or `refused inner TLS handshake`. Look for them in the last 15 minutes of `mcp-proxy` output, on Helm or on Docker Compose.